A manufacturer's developer wants his malware scanner to examine documents uploaded to Claude. The messages reaching his server contain none of the files' bytes.

Inference hooks for Claude Enterprise send an AI security server a file frame for each covered file when **Check files** (beta) is on. The bytes come only with **Send file content**, which is off by default and can be turned on only while **Check files** is on. It adds the whole file to file frames where the upload route can send it, and that can include parts that the app doesn't show.

The switch suits only a server that needs the bytes, as a scanner does. The server should also accept request bodies up to 64 MiB. If his server takes less, he can lower **Largest file size (MB)** so that file frames fit.